**Why a user profile webhook is a pointer and the profile is the record**

In the organization webhooks beta on the Claude API, a user profile event says that an enforcement action (a restriction or ban) opened or ended. Delivery isn't live, so Anthropic sends neither `user_profile.enforcement_action_opened` nor `user_profile.enforcement_action_resolved`. Endpoint registration is open, and a handler can be written against the format:

```json
{
  "type": "event",
  "id": "whe_4f2a9c1e7b3d5a8f0e6c2b9d1a7f3e5c",
  "created_at": "2026-10-15T17:02:41Z",
  "data": {
    "type": "user_profile.enforcement_action_opened",
    "id": "uprof_011CZkZCu8hGbp5mYRQgUmz9",
    "enforcement_action_id": "enac_011CZkZEq4TnWb7xLfRgPm2v",
    "organization_id": "org_011CZkZBj9RsYd3wNcHvKq6t"
  }
}
```

Nothing here says whether the action is a ban or why it opened. The payload holds identifiers: `whe_...` for the event, `data.id` for the profile, and an `enac_` ID for the action. The details come from a second request, made with `data.id`:

```
GET /v1/user_profiles/uprof_011CZkZCu8hGbp5mYRQgUmz9
```

Go exposes this call as `client.UserProfiles.Get()`, and the CLI as `ant user-profiles retrieve`.

Two properties make the profile the thing to trust. First, Anthropic sends an event only after the change is visible on the profile, so the fetch returns that change or something newer. Following a resolved event, the resolved action is absent from `enforcement_actions`. Second, arrival order is unreliable, because events might be late or out of sequence.

Picture a resolved event landing before its matching opened event. A handler that replays events in arrival order ends by marking the action open. One that fetches the profile each time finds the action gone on both fetches. If the fetch returns `404`, the profile was deleted.